**Effort levels replace disabled thinking on Claude Fable 5.2**

The effort parameter controls how deeply Claude Fable 5.2 thinks, and lower effort levels are the way to control token spend after migrating from Claude Opus 5. Remove any `thinking: {type: "disabled"}` configuration, since Claude Fable 5.2 answers it with a 400 error at any effort level. Revisit `max_tokens`, which covers thinking plus response text. Because `thinking` blocks come first, pick content blocks by `type`, as in this Python snippet where `content` is the response's list of blocks:

```python
text_blocks = [block for block in content if block.type == "text"]
```